After deploying Anthropic's agent for reviewing fund valuation packages, a backend developer wants to connect it to his firm's workflow engine. He opens the README looking for examples of the events that direct the agent's work and finds no list of them on the page.

These are called steering events. For the Valuation Reviewer managed-agent template in anthropics/financial-services, they are given in a separate file. The README's "Steering events" heading carries a single pointer to `steering-examples.json`, so that file is what he should open for the template in `managed-agent-cookbooks/valuation-reviewer`.

The arrangement is consistent across the repository. The README for the managed-agent cookbooks says that each template ships with a `steering-examples.json` file along with a per-agent README covering its security tier and handoffs.